Real-time interactions with merchants make the balance between latency and quality critical for an AI model. That balance, together with reasoning capabilities, is why one global e-commerce platform serving millions of merchants picked Claude once it had evaluated multiple AI providers. The platform is Shopify, and this account of its decision is Anthropic's, given in its enterprise AI transformation guide for retail.